**Adding thinking to an agent that already calls tools**

An agent built on the Claude API uses tools today, and its maintainers want to introduce thinking. The two features are compatible, but the existing loop needs a review against rules written for this case. The maintainers should confirm which blocks have to be returned, how changes in the middle of a turn are treated, how tool choice is affected, and at which points thinking shows up. Claude Platform groups these rules under the heading of thinking with tool use.